**Some of my native calls return `wchar_t*` and others return UTF-8 `char*`. I take it the Zoom Windows guide builds a managed string the same way for both?**

It treats them differently. In the Zoom plugin's UI Integration Guide for Zoom Video SDK Windows, a native `wchar_t*` becomes a managed `String^` through `gcnew String(name)`. A UTF-8 `char*` needs a longer C++/CLI call that also supplies `0`, `strlen(name)` and `System::Text::Encoding::UTF8`. What the two share is null handling: each returns `nullptr` when the native pointer is null. Here `m_pNative` points to the wrapped native object.

```cpp
String^ GetName() {
    const wchar_t* name = m_pNative->getName();
    return name ? gcnew String(name) : nullptr;
}

String^ GetNameUtf8() {
    const char* name = m_pNative->getNameUtf8();
    return name ? gcnew String(name, 0, strlen(name), System::Text::Encoding::UTF8) : nullptr;
}
```